**Questions and answers about the What If Explorer plugin**

*What is What If Explorer for?*
According to its marketplace listing, What If Explorer helps people find possibilities that they haven't considered. The description addresses the user directly and opens with the words "Discover possibilities you haven't considered."

*How does the listing say it does this?*
Two things are named: "what-if questions" and "niche assumptions." A what-if question, in the ordinary sense of the phrase, asks what would follow if something were different or if some event took place.

*What are those questions and assumptions based on?*
The listing's description ends with the phrase "grounded in real-world events," so actual events are the basis that it claims.

*Did Anthropic build it?*
No, the maker is Lumin. Anthropic's name appears on the listing in a different role, in the "Anthropic verified" label that the plugin carries.

*Where is it listed?*
What If Explorer appears among the plugins in the Claude marketplace, at claude.com/marketplace/plugins/what-if-explorer. That page gives the plugin's name, its Anthropic verified label, its one-sentence description and the credit to Lumin.